A platform engineer at a travel company runs long-running agents on Claude Managed Agents. They need to reach several MCP servers, and she would rather not store an API key for each.

Workload Authorization Grant (WAG), an open standard built on OAuth, removes that need. A WAG is a short-lived credential for a single agent, issued by the agent's platform. Agent platforms issue WAGs so agents can operate across an organization with access that its security team can see and control. Claude Managed Agents issues WAGs from a credential vault, so long-running agents can reach MCP servers without stored API keys. As of December 8, 2026, WAG in Claude Managed Agents was a private beta for hosted and self-hosted deployments, so she would have to request access.